`disableMobileSimulatorTools` is a managed setting for Claude Desktop that blocks the tools Claude uses to control and capture devices in the iOS Simulator pane, where Claude runs and tests iOS apps. The pane itself stays usable for the user's own taps. The value has to be the JSON boolean `true`; the string `"true"` is ignored.

```json
{ "disableMobileSimulatorTools": true }
```